A pharmacy chain's developers use Claude Code daily, and that activity clutters the report meant to show what their nightly bulk shelf-label job costs. Both endpoints of the Usage and Cost Analytics API, `GET /v1/organizations/analytics/usage` and `GET /v1/organizations/analytics/cost`, accept a `products[]` filter. Its values are `messages_api`, `message_batches_api` and `managed_agents_api`. For the batch job:

```
GET /v1/organizations/analytics/cost
  products[]=message_batches_api
```

The filter is useful because unfiltered figures span the whole organization, Claude Code and Console use included. It also has a trap: it keeps only rows attributed to the listed products. Rows with no product, and traffic attributed to a different product, are left out. The team should therefore run the same read without `products[]` and compare the filtered total against the unfiltered one to see what was dropped.